**A Go or Java admin tool that also wants usage reports**

Organization administration written in Go or Java could move from raw HTTP calls to SDK methods on August 26, 2026, as could tools in C#, PHP, Python, Ruby, and TypeScript or scripts using the `ant` CLI. A tool that also pulled usage or cost reports had to keep curl for that part. Curl likewise stayed the only route to the Claude Enterprise analytics and user-management endpoints. For the Admin API operations that the SDKs did cover, the namespace was `client.beta.organization`.